# Permitted and Excluded Queries in an Escalated `/math-proof:siege` Wave

The math-proof plugin's `/math-proof:siege` skill has a judge compose waves of queries for independent workers. From round ESC_ROUND on, while the [GOAL] claim lacks a complete written proof or refutation, the Escalation rule narrows what a query may ask. The missing statement is the one unproved claim that the judge's chain toward the goal still needs, and the closing task is the file asking for its full proof or a counterexample.

| Kind of query | Status |
|---|---|
| Attempt at the missing statement or the [GOAL] claim | Permitted |
| Question whose answer would settle or strictly reduce either | Permitted, but settling part of the objects is not a reduction |
| Another byte-for-byte copy of the closing task | Permitted |
| Named approach not under 'Tried so far' | Permitted |
| Listed approach continued, with its partial result spliced in | Permitted |
| Hardest step of the judge's sketch, as a self-contained claim | Permitted |
| A raised obstruction, to overcome or sharpen into a counterexample | Permitted |
| Goal audit under the audit rule, including a goal proved and then raised | Permitted |
| Route set aside, not refuted, or check of an unchecked PROVED chain step | Two at most in total, with at most one being the check |
| Write-up, polish, re-derivation or verification off the [GOAL] chain | Excluded |
| Recalling or reconstructing a proof from the literature | Excluded |

Write-up work is excluded because the proof-writing steps after the rounds handle it with a separate query budget. An exception covers the final two rounds, which the brief's opening 'Step: plan round …' line marks with "one further round" or "the final round". Up to two queries may then verify, or write up in full, the standing results the final document will present.

Literature recall is excluded because workers have no library to consult, although an attack may invoke known theorems.